Turning a purchase order (PO) into an invoice, using an invoice to onboard a supplier, and seeing how much cash is currently held across currencies are all tasks that a user can request from Claude in plain language, according to one Claude marketplace listing. That listing is for the Airwallex plugin, which it says can orchestrate these and other actions across the user's Airwallex account.